# Worked Example: Drafting a Zoom Plugin Use Case with Claude

Suppose a contributor wants to add a use case to the partner-built Zoom plugin in anthropics/knowledge-work-plugins. The plugin's contribution guide permits Claude or other AI assistants for creating or improving skills.

A new use case counts as a larger change, so the contributor opens an issue to discuss it first, then forks the repository and creates a feature branch. A typo or clarification would have needed only a fork, the edit and a clearly described pull request.

The guide advises specific requests. It prefers "Create a use case for RTMS audio streaming to S3" over "write about RTMS". The contributor also shares relevant existing skills as context, then follows the three recommended phases.

Research:

```
Research the official Zoom documentation for [topic].
Check the developer forum for common issues.
Find working code examples.
```

Drafting:

```
Create a skill following the SKILL.md template.
Include practical code examples.
Document known limitations and gotchas.
```

The drafted `SKILL.md` should open with YAML frontmatter holding `name` and a `description` of 1-3 sentences that includes when to use the skill. A title heading follows, then content based on the template in PLAN.md. The contributor reviews the draft and asks for improvements, as the guide's tip to iterate suggests.

Validation:

```
Cross-check all information with official Zoom docs.
Verify code examples are syntactically correct.
Ensure links are valid.
```

The guide's last tip is always to cross-check AI-generated content with official sources. Once the work follows the skill format guidelines, the contributor submits the pull request.